**There's a `geo` option when creating an external key in the Claude API. I figured I could pass whichever region I like. Which values work?**

Only `us` is supported. On the beta Create External Key endpoint (`POST /v1/organizations/external_keys`), `geo` is the data residency geo, and it selects the region in which the key is used. The parameter is optional in the request body, and `"us"` is the single value it accepts:

```json
"geo": "us"
```

The `BetaExternalKey` object that comes back also includes a `geo` string. Keep it distinct from provider-level details: an AWS key's returned `provider_config` can show a `region` such as `us-east-1`, while `geo` is a separate top-level field with the value `us`.